For the launch of a new vinyl pressing, Priya, who works at a record shop, wants a turning disc in the team's Slack. Her colleague would rather have a sign that tips gently from side to side. Both requests fall under the spin/rotate concept in Anthropic's slack-gif-creator skill, which equips Claude to build animated GIFs for Slack.

The skill rotates an object around its center with PIL, the Python imaging library it draws with:

```python
image.rotate(angle, resample=Image.BICUBIC)
```

What separates the two effects is how `angle` changes from frame to frame. When it changes linearly, the record spins steadily. For a wobble, the skill says to use a sine wave for the angle instead of a linear change, so the sign leans one way and then back the other.